A company behind a language-tutoring app runs its backend on Claude Platform on AWS. One service should create and edit user profiles and request enrollment links for them, and the engineer writing its AWS policy needs to know which permission covers which call.

Claude Platform on AWS maps every API route to an IAM action with the prefix `aws-external-anthropic`. Six actions cover user profiles:

| Action | Route |
| --- | --- |
| `CreateUserProfile` | `POST /v1/user_profiles` |
| `GetUserProfile` | `GET /v1/user_profiles/{id}` |
| `ListUserProfiles` | `GET /v1/user_profiles` |
| `UpdateUserProfile` | `POST /v1/user_profiles/{id}` |
| `DeleteUserProfile` | `DELETE /v1/user_profiles/{id}` |
| `CreateUserProfileEnrollmentUrl` | `POST /v1/user_profiles/{id}/enrollment_url` |

The tutoring service needs `CreateUserProfile`, `UpdateUserProfile` and `CreateUserProfileEnrollmentUrl`. The enrollment route has its own action, separate from profile creation. All six are account-scoped and take `Resource: "*"`.